**Mid-conversation switching: the actual risk**

Switching models mid-conversation on the Claude API puts earlier reasoning at risk, while the request itself survives. As of 2026-09-03, a switch does not fail a request, and its direction determines whether previous `thinking` blocks are used. On an upgrade from Claude Opus 5 to Claude Fable 5.1, the blocks are kept and fed to the model. On the downgrade from Claude Fable 5.1 to Claude Opus 5, Claude Fable 5.1's blocks are left out of that call.